**`Operation not permitted` in background sessions on macOS**

`Operation not permitted` can be reported by a Claude Code background session on macOS when it reads `~/Desktop`, `~/Documents`, `~/Downloads`, or another protected location. The background session host runs as its own process, so it requests access to protected folders separately from your terminal. To fix the error, open System Settings and grant access under Privacy & Security > Files and Folders, or enable Full Disk Access for the entry. Background sessions are the ones you manage in agent view (`claude agents`), which is in research preview.